# Four Misreadings of the MCP Design Principles

The Model Context Protocol (MCP) is developed under eight design principles: convergence over choice, composability over specificity, interoperability over optimization, stability over velocity, capability over compensation, demonstration over deliberation, pragmatism over purity, and standardization over innovation. The short names invite some wrong conclusions.

*"Stability means that nothing can ever be removed."*
Removal from a protocol as widely adopted as MCP is described as nearly impossible, which is different from forbidden. When a feature does come out, MCP handles it through its Feature Lifecycle and Deprecation process.

*"Capability over compensation means that weaker models get no help."*
The principle targets permanent structure added to work around limitations that are probably temporary. Its reasoning is that models advance faster than protocols, so the complexity outlasts the limitation. It does not permit ignoring present conditions. Optional context that a weaker model relies on and a stronger model disregards is counted as costing nothing.

*"Interoperability means that every participant is assumed to support the same things."*
MCP makes no such assumption. Through capability negotiation, participants declare what they support and the protocol adapts, which is how "interoperability over optimization" becomes concrete.

*"A standard always picks the theoretically correct design."*
MCP's "pragmatism over purity" says otherwise. If the "correct" design causes friction for implementers, MCP considers whether a "good enough" one serves the ecosystem better, because adoption and usability are the aims of its tradeoffs. The protocol accepts that this leaves some inconsistency, some historical accidents and some choices that hindsight might change.